**Vision in Claude Opus 4.5 and Claude Opus 4.6**

Claude Opus 4.5 and Claude Opus 4.6 have improved vision capabilities compared with previous Claude models. They do better at image processing and data extraction, and the advantage is particularly visible when multiple images are present in context. The same improvements carry over to computer use, where the two models interpret screenshots and UI elements more reliably.